The Braze connector for Claude provides access to Braze tools across 16 categories. Its marketplace listing names seven of them: campaigns, canvases, catalogs, events, KPIs, templates, and the media library, followed by "and more." Braze marketers are the intended audience, and they can use these tools through Claude to answer questions and analyze trends.